To have Claude use any connected service right away, with no additional step first, every connector must already be loaded when the conversation begins. Loading the full set at the outset costs more conversation space upfront, which is the price of that readiness. The tool access mode that behaves this way is Always available, offered under the Tool access setting to all users of Claude, Cowork, Claude Desktop, and Claude Mobile.